A research engineer supporting a mathematics group wants to change the settings of the agent that plans each round of a long proof search, and leave the agents that answer questions as they are.

The `/math-proof:siege` skill of the math-proof plugin allows this. It has three seats, one judge and two worker types, and tells Claude to choose each seat's name separately. If the agent list offers the bare name, such as `math-proof-judge`, Claude uses it. Otherwise it uses the plugin-scoped name, such as `math-proof:math-proof-judge`. Mixing the two forms is fine.

The engineer puts a copy named `math-proof-judge` in the user's or the project's agents directory. A bare-named copy there is how a user changes one seat's settings, and it is meant to win over the plugin's version. Claude records the name used for each seat in state.md, so she can confirm which one ran.